**Can I append a compaction response and keep my thread going?**

*Q: In regular Claude Messages API calls I just append the response with the `compaction` block and carry on. Same trick for message threads?*

That pattern doesn't carry over. A message thread (beta header `message-threads-2026-08-12`) is append-only, so its earlier turns can't be replaced with a summary. The API also doesn't store the response that contains the `compaction` block, which means you can't append that response and continue the thread from it.

When threshold compaction (beta header `compact-2026-01-12`) produces a summary on a thread, start a new thread from that summary. The first message of the new create request is an `assistant` message holding only the `compaction` block. Compaction on threads is available on the Claude API, Claude Platform on AWS, and Claude in Microsoft Foundry.